**Review Notes: Tightening a Claude Tag Routine Request**

A teammate drafted a request for a Claude Tag routine, a task that Claude runs on a schedule and posts in the channel.

*Draft:*

```
@Claude check the onboarding tracker regularly and tell us how it's going.
```

**Comment 1: the schedule is missing.** "Regularly" gives neither a day nor a time.

**Comment 2: the target is vague.** The draft does not say what to look for or what a post should contain.

**Comment 3: quiet days are undefined.** Add an instruction to post nothing when nothing needs attention. The routine then stays silent on uneventful days, and readers can count on each post meaning that something needs a look.

*Revised request:*

```
@Claude every weekday at 9am, compare the onboarding tracker with what was said in this channel yesterday, and post only what needs attention: anything overdue, and anything the thread says has slipped that the tracker still shows on time. Name the owner, link the message, and suggest a next step. If nothing needs attention, post nothing.
```

The revision fixes the time at 9am on weekdays, names two sources to compare, defines two kinds of finding, and asks for an owner, a link and a next step with each one.

**Comment 4: plan one round of feedback.** The first post should be handled as a draft. When it arrives, reply in its thread with whatever should change, for example "list overdue items first." Claude learns from that reply and carries it into all following runs. A little shaping at this stage keeps the posts useful, so the channel reads them instead of scrolling by.